Once a document has been cut into chunks for a retrieval-augmented generation (RAG) pipeline, every piece stands alone, no longer tied to the larger document around it. A developer who wants better RAG accuracy can address this missing link by asking Claude to supply context for each piece. The name for this approach is contextual retrieval, and it appears as a lesson in Claude Academy's "Claude with Amazon Bedrock" course.